A continuous-integration product has an agent that was created with a custom tool called `run_tests`, taking one string input, `test_path`. The developer has the Python code that runs the suite and wants the SDK to call it whenever the agent asks.

For the async session tool runner in Claude Managed Agents, which executes allowed custom tool calls on the client's behalf, a tool is an async function decorated with `@beta_async_tool`. The decorator is imported from the `anthropic` package, and the function has the same name as the custom tool on the agent.

```python
from anthropic import AsyncAnthropic, beta_async_tool

@beta_async_tool
async def run_tests(test_path: str) -> str:  # named as on the agent
    return "All 42 tests passed."

client = AsyncAnthropic()
runner = client.beta.sessions.events.tool_runner(session.id, tools=[run_tests], max_idle=None)
```

The decorated function is handed to the runner in the `tools` list.